A scientist who needs a figure may want to start from an existing template, locate a file that they or a colleague already made, or turn a rough sketch into a first draft. Claude covers all three needs through the BioRender connector. Once an active BioRender account is linked, Claude can search the scientific template library, find personal and shared BioRender files, and draft a new figure from a description, sketch, or template. Drafts use up BioRender AI usage, and searches cost nothing.